**Q: `anthropic_rbac_groups`: if I set the limit to zero, I get nothing back, right?**

No, zero has the opposite effect. In the Anthropic Terraform provider (`anthropics/anthropic`, in public beta), the `anthropic_rbac_groups` data source has a single optional argument, `max_items`. It is a Number that sets the maximum number of items to fetch. When `max_items` is 0, all items are fetched, and the same happens when the argument is left unset.

Writing `max_items = 0` therefore behaves like omitting the argument, and the read-only `items` list is filled with every RBAC (role-based access control) Group. To cap the result, give a positive number: `max_items = 10` fetches at most ten groups.